Inside an internal gateway that routes prompts for several teams, a platform engineer keeps a hand-edited file listing how much each Claude model can read and write. Adding Claude Fable 5.2 (`claude-fable-5-2`) means typing in more numbers, and an earlier typo in that file already caused trouble.

The Models API on Claude Platform fits this need. It lets code query a model's limits and capabilities programmatically, and that includes Claude Fable 5.2. The gateway can ask the Models API about the model and use the answer in place of values copied by hand.

As a point of comparison while wiring this up, Claude Fable 5.2 has a context window of 1M tokens and a maximum output of 128K tokens on the synchronous Messages API. It takes text and images as input and produces text. With the Models API supplying limits and capabilities, the engineer has less to maintain manually.